**Why a successful gateway login doesn't prove model access**

Amazon Bedrock instance credentials and Google Cloud's Agent Platform instance credentials resolve only when the first request arrives. A developer can therefore finish `/login` in Claude Code while those credentials remain untested. The way to exercise them is to send a prompt once the sign-in is done. That prompt is the last step in bringing up Claude apps gateway, the self-hosted service that holds the organization's upstream credential and sits between Claude Code and the model provider.